A junior developer is copying a URL from a sample workflow to wire up a to-do feature for Zoom. His reviewer asks where the path came from and whether a sample is the right place to get it.

The partner-built Zoom plugin in Anthropic's knowledge-work-plugins repository separates these two jobs. Its Tasks reference, `skills/rest-api/references/tasks.md`, is meant for endpoint discovery and inventory, and its methods and paths are generated from the official Zoom API Hub `paths` object. The rest-api skill's `examples/` directory, which the reference writes as `../examples/`, is for orchestration patterns, meaning how calls are combined into a flow. The reference says to use the examples "not as the canonical source of path names." He can follow the sample's sequence of calls, but he should confirm each path, such as `/tasks/items/{taskId}/comments`, against the Tasks reference.